# Pre-Release Checklist Drawn from the plugin-dev Best Practices

The skills in plugin-dev, Anthropic's Plugin Development Toolkit for Claude Code, all emphasize four groups of best practices. They can be turned into questions to ask of a plugin before it ships.

**Is it secure?** The "Security First" group has four items.
- Hooks, the plugin's event-driven automation, validate their input.
- MCP (Model Context Protocol) servers use HTTPS/WSS.
- Credentials come from environment variables.
- The plugin follows the principle of least privilege.

**Is it portable?**
- `${CLAUDE_PLUGIN_ROOT}`, the variable used for portable paths, appears everywhere it applies.
- Paths are relative only.
- The plugin uses environment variable substitution.

**Has it been tested?**
- Configurations were validated before deployment.
- Hooks were tested with sample inputs.
- Debug mode (`claude --debug`) was used.

For a plugin with hooks, the hook-development skill supplies three utility scripts that support this group:

```bash
# Validate hooks.json structure
./validate-hook-schema.sh hooks/hooks.json

# Test hooks before deployment
./test-hook.sh my-hook.sh test-input.json

# Lint hook scripts for best practices
./hook-linter.sh my-hook.sh
```

Choose validate-hook-schema.sh when the question is whether hooks.json has the right structure, test-hook.sh when a hook needs a trial against an input file, and hook-linter.sh when a script should be checked against best practices.

**Is it documented?**
- The README file is clear.
- Environment variables are documented.
- Usage examples are included.